A support lead at a coworking company has a tool that shortlists the agreements most relevant to a tenant's question, and he wants to pass Claude tighter material before it answers. If the tool follows Summary Indexed Documents, the document-level Retrieval-Augmented Generation (RAG) approach in the Claude Cookbook guide "Summarization with Claude" (August 7, 2024), the step to add is reranking. In that approach, each document is summarized, and a model scores each summary's relevance to the query. Reranking comes after this scoring and before the answer. It further refines and compresses the top-K results, the K highest-ranked ones, so that the most concise and relevant information is presented to the model. The step is optional: the pipeline can also go straight from relevancy scoring to answering the query.